**Your HTTP client determines how Claude API spans attach to C# traces**

Whether a C# program sends its Claude API requests through the Anthropic SDK settles how the API's OpenTelemetry spans get tied to the program's own traces. Code that uses the SDK places the call within one of its own spans, which it opens with `ActivitySource.StartActivity`. Code that builds requests by raw HTTP, or through some other client, copies the trace context of the active span into the outgoing headers, and the method for that is `TraceContextPropagator.Inject`:

```csharp
new TraceContextPropagator().Inject(
    new PropagationContext(Activity.Current?.Context ?? default, Baggage.Current),
    request,
    (carrier, key, value) => carrier.Headers.Add(key, value));
```